A crossword publisher plans to move its clue-writing tool to a different Claude model. The requests carry a model name, a prompt and a length limit, and nothing about how hard the model should work. The developer therefore expects a like-for-like comparison.

It may not be one. The Claude API's `effort` setting is a lever that trades cost against intelligence. A request that leaves it unset runs at the model's default level, and default effort differs by model. After the switch, the same request can run one level higher or lower even though no `effort` setting was touched.

Before comparing the two models, look up what each does when `effort` is omitted, whether it accepts `effort`, and which levels it supports. Use the live Models API or current documentation, since these details change across releases. Note both defaults in the cost profile.